**Q: We're just getting started with the Claude API, and everything we're building is internal tooling for our own staff. Do we have to set up user profiles?**

You don't. An organization whose own company is the only one using Claude has no need for user profiles.

The deciding question is who the requests are for. User profiles serve organizations that send requests for end customers, meaning customers who use Claude through the organization's product or platform. They let Anthropic tell each end customer's traffic apart, so a restriction or ban can apply to one profile instead of the whole organization. If you later let customers use Claude through a product of yours, ask the question again, because the requests would then be for someone else.